To see how many cache tokens or thinking tokens a Claude API request involved, read the response that came back from the call. Both counts appear in its usage object. The same response also explains why Claude stopped generating, through its stop reason. These two pieces of information are part of what the Create a Message endpoint returns.